**Installment contracts in the /demand-draft skill**

The /demand-draft skill in the litigation-legal plugin of Anthropic's claude-for-legal repository sets a default legal framework for one class of dispute: a breach-of-contract demand over a multi-delivery goods contract under the U.C.C., where goods arrive in multiple shipments, lots or deliveries over time. For these letters Claude is told to use the installment-contract framework of U.C.C. § 2-612. It is told not to default to the perfect-tender rule of § 2-601 or to the single-delivery buyer's-remedies framework of § 2-711.

The skill's reasoning is that perfect tender applies cleanly to single-delivery goods contracts and does not transfer cleanly to installment contracts. As the skill describes § 2-612, it sets two thresholds. A buyer can reject a nonconforming installment only when the nonconformity substantially impairs the value of that installment and cannot be cured. A buyer can treat the whole contract as breached only when the nonconformity substantially impairs the value of the whole contract.

Several drafting instructions follow. Section 2-612 is cited as the primary framework. Sections 2-711 and 2-712 (cover) appear as remedies flowing from breach, while the breach standard itself is stated in § 2-612 terms. A `[SIGNER NOTE:]` block above the draft tells the signer which framework was used and asks the signer to confirm that the contract's delivery structure supports installment characterization before sending. Where the intake does not settle the structure, such as whether the contract called for separate lots or one shipment was split for convenience, Claude raises a `[VERIFY: ...]` question instead of silently asserting that § 2-612 applies.

Single-delivery breaches keep § 2-601 perfect-tender framing, and the skill says not to conflate the two.